**Setting up an iOS or Android app in RevenueCat from Claude Code**

Adding an iOS or Android app to RevenueCat can be done as a guided walkthrough in Claude Code that covers store credentials and SDK code snippets. For an iOS app, the user names the platform and a bundle ID, shown here with the placeholder `com.myapp.bundle`:

```
/rc:create-app ios com.myapp.bundle
```

This walkthrough is the `/rc:create-app` slash command of the RevenueCat plugin for Claude Code.